`initialPrompt` is a field that agents in Claude Code can declare in their frontmatter, starting with version 2.1.83. Declaring it auto-submits a first turn. The same release of Anthropic's terminal coding tool deprecated the `TaskOutput` tool. The replacement is to use the `Read` tool on the background task's output file path.